**Q: A teammate wants to delete every `cache_control` field from our saved transcripts. I objected because those transcripts contain thinking blocks we resend to the Claude API. Who's right?**

Your teammate, as far as thinking validity goes. Preserved thinking relies on a prefix check: when a `thinking` block comes back, the API verifies that the conversation preceding it hasn't been edited. `cache_control` markers are outside that comparison. You can remove them, add new ones, or shift them from one place to another, anywhere in the request, and the replayed blocks still verify. If you are diffing consecutive requests to find out why thinking was invalidated, treat marker differences as checked and fine, and look for the edit elsewhere.